**Second request after a compaction pause: same config as the first? (Python)**

Nearly. In this Claude Messages API beta pattern, the first call pauses and the second leaves out `pause_after_compaction`:

```python
response = client.beta.messages.create(
    betas=["compact-2026-01-12"],
    model="claude-opus-5-6",
    max_tokens=16000,
    messages=messages,
    context_management={
        "edits": [{"type": "compact_20260112", "pause_after_compaction": True}]
    },
)

if response.stop_reason == "compaction":
    messages.append({"role": "assistant", "content": response.content})
    response = client.beta.messages.create(
        betas=["compact-2026-01-12"],
        model="claude-opus-5-6",
        max_tokens=16000,
        messages=messages,
        context_management={"edits": [{"type": "compact_20260112"}]},
    )
```

Two cautions apply. If the `compaction` block's content is `None`, no summary exists and the original messages must be retained. Also, this `if` overlooks a summary blocked by safeguards, whose stop reason is `refusal`; looking for the `compaction` block catches every pause.